**Our agency network blocks `api.anthropic.com`, and we'd like Claude Desktop to keep updating itself. Do we have to unblock that host?**

No. In Claude for Government, turn on **Check for updates on releases.claude.com** on the admin portal's **Config** page. Claude Desktop then checks `releases.claude.com` for updates instead of `api.anthropic.com`. The setting is off by default and is the one to enable when that host is blocked and you leave automatic updates on.

Allow two hosts through your network:

```
releases.claude.com    (the update check)
downloads.claude.ai    (new versions)
```

The setting needs Claude Desktop 1.26832.0 or later, and earlier versions ignore it.